# "In the cloud" and "remote" are different categories in the Compliance API

Claude Enterprise organizations retrieve session transcripts through two Compliance API endpoint families. Local endpoints (`/v1/compliance/apps/sessions/local`) return sessions that run on users' machines. Remote endpoints (`/v1/compliance/apps/sessions/remote`) return sessions that run in the cloud in Anthropic-managed environments. Treating "remote" as a synonym for "cloud" produces mistakes in two directions.

**Some cloud sessions are not remote sessions.** Claude Code cloud sessions, including Claude Code cloud scheduled tasks, run on cloud infrastructure instead of the user's machine, yet the session endpoints do not return them. The exception is a Claude Code cloud session that belongs to a project in the new projects experience. The remote family draws on four origins only: Cowork, Claude Tag, Claude Duet, and the new projects experience.

**Some remote sessions run outside Anthropic-managed environments.** A Claude Tag session on a self-hosted runner pool still comes from the remote endpoints. Sessions in the new projects experience come from them wherever they run.

The `product_surface` value in a response identifies the product:

| Session | `product_surface` | Coverage |
| --- | --- | --- |
| Cowork in the cloud, including starts from claude.ai web or mobile and cloud runs of Cowork scheduled tasks | `cowork_remote` | Stable |
| Claude Tag, started in Slack | `claude_tag` | Beta |
| New projects experience (a project's conversation and its threads) | `claude_projects` | Beta |

On the local side, coverage is stable for Cowork, Claude Code, and Claude for Microsoft 365. It is in beta for Claude Science, Claude in Chrome, and the Claude add-ins for Google Docs, Google Sheets, and Google Slides.